A reader of a financial model can tell what kind of cell they are looking at from its text color: red signals an error or flag to be resolved, green a link to another sheet, black a formula or calculation, and blue a hardcoded input that the user may change. This four-color convention, which the skill itself describes as industry standard, is the one Claude is told to follow in Task 2 (Financial Modeling) of Anthropic's initiating-coverage skill in the equity-research plugin.